# Lookup table: which part of the Claude Console answers your session question?

Developers and Admins, the only roles with access to the session viewer, can answer most questions about a Claude Managed Agents (beta) session without code. Start from the Sessions page at `platform.claude.com/sessions` and select a session to open the viewer. The Inspector named below is the viewer's resizable side panel, and it has five tabs: Session, Events, Tools, Resources and Threads.

| Question | Where to look |
| --- | --- |
| Who created this session, when, and with which agent? | Sessions page, which also lists status, token usage and cost for every session in the workspace |
| When was each thread busy? | Timeline minimap, a zoomable overview with one lane per thread in multiagent sessions |
| How do I reach the event behind a burst of activity? | Select its mark on the minimap |
| How did cost accumulate? | Session tab, which shows cumulative cost over time alongside details and metadata |
| How much of the budget is spent? | Session tab, when the session has a budget |
| Which tool fails or runs slowly? | Tools tab: call counts, failures, median duration |
| Which thread has the largest context or cost? | Threads tab; select a thread for its agent, model and context usage |
| Where is a file, repository or memory store mounted? | Resources tab, which gives container paths |
| What did this session change in a memory store? | Resources tab, which shows each store's memories and the session's changes |
| What did the agent produce? | Resources tab, listing files written to `/mnt/session/outputs` |
| Which skills are attached to the agents? | Resources tab |